**Our parser grabs the first text block and trusts the field order. Anything to change for structured outputs on Claude Sonnet 5.6?**

Both habits need to go, and a check needs to come first. For structured outputs and strict tool use on Claude Sonnet 5.6, read Messages API responses like this:

- **Stop reason before anything else:** Accept a JSON output only when the stop reason is `end_turn`. Execute tool calls only when it is `tool_use`.
- **Last `text` block:** Take the JSON from the final one, since an earlier block may contain incomplete JSON.
- **Keys, not positions:** Look up each value by its key, because Claude Sonnet 5.6 might return fields in a different order from your schema.